**Q: No lawyer on hand and a DPA to sign. Where does the claude-for-legal dpa-review skill say to look?**

It points to your professional regulator's referral service, which it calls the fastest starting point. This advice appears in the gate that the `dpa-review` skill, part of the privacy-legal plugin in Anthropic's claude-for-legal repository, places before a Data Processing Agreement (DPA) is signed. It is addressed to non-lawyers who need a licensed attorney, solicitor, barrister or other authorised legal professional in their jurisdiction. The skill names these bodies:

- **US:** the state bar.
- **England & Wales:** the SRA or the Bar Standards Board.
- **Scotland, Northern Ireland, Ireland, Canada and Australia:** the Law Society.
- **Elsewhere:** the jurisdiction's equivalent.